**Briefing: coordinating many instances in a Zoom meeting service**

The Zoom plugin in anthropics/knowledge-work-plugins contains a reference architecture for high-volume meeting creation with fallbacks. Four of its points concern a service that runs as many instances and shares work, credentials and API capacity.

**Routing.** Commands (meeting create and update requests) and events (webhook notifications) travel on streams. The recommended partition key is `meetingId` or `hostUserId`, so that one consumer shard sees all the updates belonging to a given meeting.

**Singleton jobs.** Some work is shared by the whole fleet and should have one owner at a time. The reference recommends a distributed lock for it, citing the rotation of refreshed tokens and the leader of the reconciliation scheduler.

**Shared credentials.** The example `TokenBroker` caches the access token it fetches. After a refresh it records `accessToken` together with `expiresAtMs`, computed as the current time plus `expires_in * 1000`. The cache entry gets a TTL in seconds of `Math.max(60, fresh.expires_in - 90)`, which is a minute and a half less than the token's lifetime and at least 60 seconds in every case.

**Rate control.** `TokenBucket(capacity, refillPerSec)` limits how fast calls go out. A new bucket is full, and `take()` tops it up from elapsed time before spending:

```ts
async take() {
  while (true) {
    const now = Date.now();
    const elapsedSec = (now - this.lastRefill) / 1000;
    this.tokens = Math.min(this.capacity, this.tokens + elapsedSec * this.refillPerSec);
    this.lastRefill = now;
    if (this.tokens >= 1) {
      this.tokens -= 1;
      return;
    }
    await sleep(100);
  }
}
```

Refills stop at `capacity`. A caller that finds at least one token spends it and continues, and any other caller waits 100 ms before looking again.